**`computer_toolset_20260801` and `computer_20251124` on Claude Sonnet 5**

`computer_toolset_20260801` is a toolset for computer use, the capability that lets Claude operate a computer's interface. `computer_20251124` is a tool version for the same capability. Claude Sonnet 5 supports computer use through both. Note the difference in naming: the toolset identifier contains the word `toolset` and ends in `20260801`, whereas the tool version has no such word and ends in `20251124`.